**Q: Which `$ref` values may my MCP validator resolve on its own?**

Only local ones. Under SEP-2106, the Model Context Protocol (MCP) proposal created on 2026-01-06, implementations MUST NOT automatically dereference `$ref` values that resolve to a network URI. The proposal counts as a network URI anything that is neither a same-document JSON Pointer, such as `#/$defs/Foo`, nor an internal `$anchor`.

```json
{ "$ref": "#/$defs/Foo" }
```

A reference like the one above stays inside the schema document, so the prohibition does not cover it. "Automatically" has a defined meaning here: as part of normal validation or schema processing, without explicit operator action. The rule exists because fetching remote references lets a malicious tool definition trigger server-side request forgery. An opt-in fetching mode is permitted, but it MUST be disabled by default.